**Excluding sites from a managed agent's searches and fetches**

To stop a Claude Managed Agents agent from reaching certain sites, or to confine it to a chosen list, a developer edits the `configs` array of `agent_toolset_20260401`. This became possible on August 19, 2026. The entry for `web_fetch`, which also took `max_content_tokens`, and the entry for `web_search`, which also took `user_location`, could each carry a domain setting: `blocked_domains` to exclude sites or `allowed_domains` to permit them.